`config()` in the Zoom Apps SDK throws an error when the app is not running in the Zoom client. The Zoom plugin's troubleshooting guide treats this as expected in a browser and advises wrapping the call in try/catch and showing a browser fallback UI. A failure inside Zoom is a different case: there the developer should check that the capabilities passed to `config()` match the app's scopes. The call can also hang forever when the SDK is not initialized, and for that the guide recommends a 3-second timeout fallback.

```javascript
const config = await zoomSdk.config({...});
```